**Developer: Reload Window** is the VS Code Command Palette command to run when the chat panel of the Claude Code VS Code extension opens empty. It comes second: first update the extension to v2.1.309 or later, and then reload. The Command Palette opens with `Cmd+Shift+P` on Mac or `Ctrl+Shift+P` on Windows and Linux. After the reload, the panel may display a `Claude Code couldn’t load` notice, and in that case the next move is to try the steps that the notice lists.